"The PM asked at 4:47pm. They want an answer, not a memo." That line explains why speed is the goal of one legal triage tool from Anthropic. The tool assumes that most quick legal Slack questions sort into three kinds: harmless ones to clear quickly, genuine issues to send on for a proper look, and seemingly fine ones with a trap that has to be caught. Sorting a question among those kinds in under a minute is the purpose of `is-this-a-problem`, a skill in the product-legal plugin of the anthropics/claude-for-legal repository.